**`enableAllProjectMcpServers`, `enabledMcpjsonServers` and `disabledMcpjsonServers`**

These three Claude Code settings govern the MCP servers in a project's `.mcp.json` file. `enableAllProjectMcpServers` approves every server in project `.mcp.json` files without a prompt. `enabledMcpjsonServers` approves specific servers from the file, and `disabledMcpjsonServers` rejects specific servers from it. All three have the scope `Any file`, so they can be written in user, project, local, or managed settings.